**"I can't read [file]" from a Claude for Legal plugin. Fix?**

Most often this means the plugin is project-scoped, installed for one project only, and the file sits outside that project folder. You have two ways out: move the file into the project folder, or reinstall the plugin user-scoped so that it works from any folder.

To switch scope, uninstall first, then install again from your home directory:

```
/plugin uninstall <plugin>
/plugin install <plugin>@claude-for-legal
```

Replace `<plugin>` with the name of your plugin, such as `privacy-legal`, and pick user scope if the install asks you to choose.